**One authorization request, traced in order**

The Zoom plugin for Claude (anthropics/knowledge-work-plugins) walks through a Zoom OAuth flow among three parties: the app, the user's session and Zoom OAuth. It uses the placeholder `"abc123"` for `state`, the random value that protects the flow against Cross-Site Request Forgery (CSRF).

1. The app generates the state before redirecting to OAuth, here `state = "abc123"`.
2. It stores the value in the user's session, so `session.oauthState` holds `"abc123"`.
3. It redirects the user to `https://zoom.us/oauth/authorize`. In the plugin's code, the URL carries `response_type=code`, a `client_id` taken from `process.env.ZOOM_CLIENT_ID`, a `redirect_uri` taken from `process.env.ZOOM_REDIRECT_URL`, and `state`, and the redirect is `res.redirect(authURL.toString())`.
4. The user authorizes.
5. Zoom sends the user to the app's callback with the authorization code and the same state in the query string: `/callback?code=xyz&state=abc123`.
6. The app retrieves the state from the session.
7. It checks equality, `state === sessionState`. Here both sides are `"abc123"`, so the check passes. Had they differed, the app would reject the request as detected CSRF.
8. The app exchanges the code for a token.

One more action falls between steps 7 and 8 in the plugin's example code. Because the state is meant for one-time use, the callback clears it with `delete req.session.oauthState` once it has been verified, and only afterward proceeds with the token exchange.